**`mcp_message`: one MCP prompt message in, one Claude API message out**

`mcp_message` takes a single message from a Model Context Protocol (MCP) prompt and returns it in Claude API message format. The Anthropic Python SDK exports it from `anthropic.lib.tools.mcp`. Because a fetched prompt keeps its messages in `prompt.messages`, a list comprehension converts them all. The example assumes an `AsyncAnthropic()` instance called `client` and an initialized session called `mcp_client`.

```python
from anthropic.lib.tools.mcp import mcp_message

prompt = await mcp_client.get_prompt(name="my-prompt")
response = await client.beta.messages.create(
    model="claude-opus-5-6",
    max_tokens=1024,
    messages=[mcp_message(message) for message in prompt.messages],
)
print(response)
```